**Worked example: tracing `CheckQuality()` from the Zoom plugin's Windows Meeting SDK guide**

`CheckQuality()` is a method of `QualityMonitor`, the example C++ class in the service-quality guide of the Zoom plugin for Claude. It reads four `ConnectionQuality` enum values. `GetVideoConnQuality(true)` gives `videoSend`, `GetVideoConnQuality(false)` gives `videoRecv`, and `GetAudioConnQuality(true)` and `GetAudioConnQuality(false)` give `audioSend` and `audioRecv`. The method makes no query for screen sharing.

Suppose the calls return `Conn_Quality_Good` for sent video, `Conn_Quality_Bad` for received video, `Conn_Quality_Excellent` for sent audio and `Conn_Quality_Not_Good` for received audio.

Logging comes first. Each value passes through the private helper `QualityToString`, whose switch statement returns "Unknown", "Very Bad", "Bad", "Not Good", "Normal", "Good" or "Excellent", in the order of the enum, with "Unknown" as the default. The warning tests follow:

```cpp
if (videoSend <= Conn_Quality_Bad || videoRecv <= Conn_Quality_Bad) {
    std::cout << "[!] Video quality issues detected" << std::endl;
}
if (audioSend <= Conn_Quality_Bad || audioRecv <= Conn_Quality_Bad) {
    std::cout << "[!] Audio quality issues detected" << std::endl;
}
```

A value counts as poor when it is `<= Conn_Quality_Bad`, and one poor direction is enough to produce a warning. Received video meets the test, so the video warning prints even though sent video is good. `Conn_Quality_Not_Good` sits above `Conn_Quality_Bad` in the enum, so the separate audio warning stays silent. The console shows:

```
=== Connection Quality ===
Video: Send=Good, Recv=Bad
Audio: Send=Excellent, Recv=Not Good
[!] Video quality issues detected
```